Company 101 is a seven-chart group within the required charts of the initiating-coverage skill in Anthropic's anthropics/financial-services repository. Task 4 (Chart Generation) lists its members as chart_05 Company Overview/Timeline, chart_06 Key Milestones Timeline, chart_07 Organizational Structure, chart_08 Product Portfolio Overview, chart_09 Customer Segmentation, chart_15 Market Size Evolution (TAM, the total addressable market) and chart_16 Competitive Positioning Matrix.